# Memo to a new teammate: why our Claude Fable 5.1 dashboard reader has a container

Welcome to the project. You asked why a service that answers questions about screenshots and screen recordings of dashboards runs Claude Fable 5.1 as an agent with a container attached, when sending each image along with a question looks simpler.

The reason is detail. Our dashboards are crowded with small labels and overlapping lines. Claude Fable 5.1 performs best on that kind of input when it can work in rounds: analyze the picture, crop into an area, then verify visually what it found. When answers about charts or dense images miss something, crop and zoom tools are the recommended fix, so we built them in.

We had two options for doing that.

* **An agent with a container.** This gives the full benefit, and it is what we run.
* **An image-cropping tool by itself.** This tool returns a chosen region of an image, cropped and enlarged. It still helps, and it is the route to take if a container is more overhead than a project can carry.

When you change the container, keep two things in place. The raw files have to be in it, which for us means both the screenshots and the recordings, since the container can hold images or videos. It also needs basic image-processing libraries. PIL and OpenCV are examples of the kind of library meant, and we install both.

If you later build a smaller service where operating a container is hard to justify, do not fall back to giving Claude Fable 5.1 no vision tools at all. Use the standalone cropping tool for that case.